**Silly question maybe, but since I'm still importing the OpenAI SDK, do I keep my OpenAI key when the requests go to Claude?**

Replace it. The OpenAI SDK compatibility layer of the Claude API authenticates with a Developer API key, which comes from the Claude Console. That key goes where your OpenAI key used to be.

Check what kind of key you have, because one case needs an extra step. If it is a personal key or a service account key scoped to the organization, each request must also carry the `anthropic-workspace-id` header. Sending it once isn't enough; it has to go out on every request. A simple way to cover that is to set it as a default header on the OpenAI client.